**Surely an async stream only borrows a thread while a chunk is being handled? If so, a fixed pool of eight should cover both streams and normal async calls in my Java app.**

A stream keeps its thread longer than that. In the Anthropic Java SDK, each async stream occupies one thread of the `streamHandlerExecutor`, the executor that runs stream handlers, until the stream ends.

Apply that to your pool. If the same eight threads also serve as the `completionExecutor`, which starts async requests and processes their responses, eight open streams take all of them and every other async call is delayed. This is why a single bounded executor should never be passed to both `completionExecutor` and `streamHandlerExecutor`. Give the two settings separate executors.